**Conditional workflow branching**

Conditional workflow branching, in the `advanced-workflows.md` reference of the command-development skill (Anthropic's plugin-dev plugin), refers to Claude Code slash commands that adapt based on conditions. The example is a deploy command that takes an environment as `$1` and runs pre-flight checks through inline Bash execution:

```markdown
---
description: Smart deployment workflow
argument-hint: [environment]
allowed-tools: Bash(git:*), Bash(npm:*), Read
---

# Deploy to $1

## Pre-flight Checks

Branch: !`git branch --show-current`
Status: !`git status --short`
```

It also runs `npm test` inline, and its last line asks "Ready to deploy? (yes/no)".